**The product filter on the Analytics Overview tab**

The Overview tab of Analytics has a product filter, and selecting Claude Science in it serves two purposes: seeing Claude Science spend, and comparing active members across products. Analytics opens from the user menu. The Overview tab is distinct from the Claude Science tab, which shows adoption and session metrics for the product.